When Claude requests several tools in a single turn, the Python MCP (Model Context Protocol) tutorial client does not reply call by call. All of the calls are executed first, and their results travel back together in a single user message; the Messages API rejects a conversation in which the assistant's `tool_use` blocks and the answers to them do not line up. A follow-up question also works, because earlier exchanges are kept between queries. Both behaviors belong to the query processing of the `MCPClient` class.